Sofia is building an internal admin dashboard for a Claude Enterprise retailer. After someone clicks a button to clear a team's Claude Code configuration, she wants to show a confirmation naming the affected group, and she needs to know what comes back.

The Delete RBAC Group Claude Code Managed Settings endpoint, part of the beta Claude Code Managed Settings API for Claude Enterprise organizations, responds to a successful call with HTTP 200 and a `BetaDeletedClaudeCodeRBACGroupManagedSettings` object. The object has two fields: `rbac_group_id`, the group's ID, and `type`, whose value is always `claude_code_rbac_group_managed_settings_deleted`.

```json
{
  "rbac_group_id": "rbac_group_012rppKaSVsmTo6NqRDXQXNF",
  "type": "claude_code_rbac_group_managed_settings_deleted"
}
```

Her dashboard can display `rbac_group_id` and use `type` to confirm the result.